**Decision guide: how much retrieval machinery does a RAG system need?**

The Claude Cookbook guide "Enhancing RAG with contextual retrieval" (September 13, 2024) matches three retrieval setups to three sets of requirements. The percentages below are Pass@10, the rate at which the correct chunk appeared in the top 10 results on the guide's 9-codebase dataset.

**Traffic is high and cost matters: contextual embeddings alone (92%).** This technique adds generated context to each chunk before embedding. The expense is paid once at ingestion, about $3 for the guide's dataset with prompt caching, and queries add no further cost. The guide names it the best performance-to-cost ratio for most production RAG systems.

**The goal is a balanced production system: hybrid search with contextual BM25 (93%).** Adding BM25 keyword search alongside embeddings gives strong performance, still without per-query costs. The burden is operational: Elasticsearch infrastructure has to be set up and maintained.

**Accuracy comes first and latency is tolerable: the full reranking pipeline (95%).** A reranking model rescores a larger candidate set and gives the best precision of the three. Every query takes 100-200 ms longer and incurs an API cost of roughly $0.002, so one million queries would cost about $2,000 in reranking calls.

The question that separates the first option from the other two is whether an extra 2-3 percentage points of precision justify more infrastructure or a bill that grows with each query. When they do not, contextual embeddings are enough.

**Where to run it.** AWS users can begin with the Lambda function in `contextual-rag-lambda-function`. GCP users can spin up their own Cloud Run instance and follow a similar pattern.